For a history documentary, producers want background gathered on several battles, ships and commanders at once. The studio's one engineer would like a single agent definition that can divide the job among duplicates of itself.

A self-delegating agent in Claude Managed Agents (beta) is one `client.beta.agents.create` call in the Python SDK. It takes a `name`, a `model`, a `system` prompt, `tools`, a `multiagent` block whose roster (the delegation list) is `{"type": "self"}`, and a `description` stating what a spawned copy is for. Web tools are enabled because the research is online.

```python
agent = client.beta.agents.create(
    name="Research assistant",
    description="Researches a question end to end. A copy can be spawned to own one well-scoped sub-question.",
    model="claude-opus-5-6",
    system="Delegate each independent sub-question to a copy of yourself, then verify and combine their reports. When a request needs dozens of sources read, start a workflow run.",
    tools=[{"type": "agent_toolset_20260401",
            "default_config": {"permission_policy": {"type": "auto"}},
            "configs": [{"name": n, "enabled": True} for n in ("web_fetch", "web_search")]}],
    multiagent={"type": "multiagent_20261001",
                "subagents": {"type": "enabled", "predefined_agents": [{"type": "self"}]},
                "workflows": {"type": "enabled"}},
)
```